The weather routine is an opt-in status routine in Anthropic's On-Call Kit. In the kit's fictional web-shop example, the team opted in on 2026-07-06, after two overlapping incidents made "what's the state of things" questions spike. The example's filled `ONCALL.md` records the cadence targets. Its `weather-week.md` shows a week of the routine's cycle log: six posts, dozens of silent cycles, and a reason for every skip.